**Q: I've just inherited a Google Ads account and want a one-time look at what's wrong with it. Does the Supermetrics plugin for Claude have something for that?**

It does. The ad-account-audit skill in the Supermetrics Ads & Marketing Analytics plugin, listed in the Claude marketplace, runs ad account audits through Supermetrics. An audit is a one-off review of a single account, which can be on Google Ads, Meta Ads, Microsoft Advertising, LinkedIn Ads, TikTok Ads or Snapchat. Findings come ranked by severity, and tracking is one of the areas they address. Since the skill reviews one account, someone checking many accounts or agency clients in one pass would look to the plugin's portfolio-analyst instead.